"Keep it professional" is the entire moderation brief that a developer received for a company's new employee message board. He is about to write a prompt for Claude, but he cannot say which posts the brief would actually rule out.

For content moderation with Claude, the work starts before the prompt. First, create examples of content that should be flagged and content that should not be flagged. Include edge cases and challenging scenarios that a moderation system might find difficult to handle well. Afterward, review the examples to create a well-defined list of moderation categories.

On the message board, that could mean drafting an ordinary complaint about Mondays, a joke that uses violent words as a metaphor, a fake prize offer and an indirect threat. Sorting those posts shows him which categories the board needs, and the resulting list can be customized for the company.